**Design note: a prompt panel for a Claude Agent SDK application**

The panel is shown when our `canUseTool` callback (`can_use_tool` in Python) is waiting on the user. It covers two cases: clarifying questions, which Claude sends through the `AskUserQuestion` tool, and approval requests for other tools.

**Question cards.** The `AskUserQuestion` input contains a `questions` array, and we render one card per entry from its four fields.

| Field | Use in the card |
| - | - |
| `question` | Full text shown as the body |
| `header` | Card title |
| `options` | The list of choices |
| `multiSelect` | Selects the input control |

A `header` is a short label of at most 12 characters, such as "Format" or "Sections", so the title area can stay narrow. When `multiSelect` is `true` the user may choose several options and the card uses checkboxes. Otherwise it uses radio buttons.

**A text box on each card.** We are choosing to support free-text input for users who find that none of the options fit. When the box is used, the user's custom text becomes the value for that question in the `answers` object that we return, where a selected label would normally go.

**A "new instruction" control on approval requests.** A user looking at a pending tool request may want to change course completely. For that case the control sends the new instruction to Claude directly through streaming input, which bypasses the current tool request and gives Claude entirely new instructions. A smaller nudge is handled separately, by denying the tool with a guiding message.